The `openshell-policy-advisor` skill, part of NVIDIA OpenShell's policy advisor guide, sets out how an agent should regard a denied request. Its instruction is: "When a request fails with `policy_denied`, do not treat the denial as final if the user task still needs the request." The condition matters, because the instruction applies when the denied request is still required for what the user asked. In that case the agent goes on to propose a narrow policy change.